A language tutor has already made a simple flashcard app by describing it to an AI. Now she wants the app itself to contain AI for her students to use, and she asks whether a non-programmer can go that far.

Vibecode is enabling its users to do this with the Claude Agent SDK. Anthropic's case study calls the results agentic apps, meaning applications with AI capabilities built directly into them. AI then appears in two places: it builds the app, and it is part of the finished product.

Vibecode CEO Ansh Nanda explained the aim: "We don't want people to just be able to build apps with AI. We want people to push the edges of possibility and actually create agentic apps. We believe vibe coders will be pushing the boundary with what is possible, not just creating simple applications."